A warehouse dashboard asks Claude Sonnet 5.5 to rank restocking priorities. The prompt says to respond in JSON, and the developer has piled up cleanup code to cut away the explanation that often comes before the object.

Structured outputs on the Claude API are the better fit wherever they are available. With this feature, the response text is JSON that conforms to the schema he supplies, so he has nothing to pick out of surrounding prose and the cleanup code can go. Asking for JSON in the prompt is the fallback for when structured outputs can't be used.

One consequence matters for ranking, which takes a few steps of working out. Because the text contains JSON alone, Claude Sonnet 5.5 can reason only in its thinking. He should use adaptive thinking for these requests and end the system prompt with "Think the problem through before you answer."